**Textbook passage: a migration run as a controlled experiment**

The `/claude-api preserved-thinking-migration` subcommand of the `claude-api` skill looks for code that invalidates `thinking` blocks on the Claude Messages API by editing the prefix, the part of a request that precedes them. Its method resembles laboratory practice in four ways.

**Check the instrument.** In the Scope step, the skill first determines whether the integration is affected at all. It then sends three test requests whose purpose is to confirm that the API reports an edit made on purpose.

**Take a baseline.** The Measure step replays sessions captured from your integration with `"drop_block"`. The result identifies the conversations that lose `thinking` blocks, the turn where each loss occurs, and the reason. A replay asks for just a few output tokens and sets `tool_choice` to `none`, so your tools are never executed.

**Change one variable.** During Fix, each prefix edit is replaced with the matching pattern from "Change tools or instructions without failing the prefix check", and a fresh measurement follows every replacement. The Report step then pairs each cause with its change and gives before and after counts.

**Look at outcomes.** A count of dropped blocks is not a quality score. When the project has an eval, the skill additionally compares scores and token usage with dropped `thinking` blocks and without them.

The experiment is not free. The three test requests and all replays are real API requests billed at the model's normal rates, and the skill states the cost and asks for your approval before sending them.